A consultant wants to show a client what an agent is doing during a long build, and she has no time to write a monitoring page.

With the harness from anthropics/cwc-long-running-agents she needs no dashboard code, because everything the agent does lands on disk. Four terminal commands cover it:

```bash
watch -n 2 'tail -20 PROGRESS.md'                          # its own notes
watch -n 5 'git log --oneline -8'                          # work saved
watch -n 5 'find screenshots -name "*.png" | tail -5'      # what it sees
watch -n 2 'wc -l < .claude/.evidence-reads 2>/dev/null'   # evidence reads (resets to 0 after each gated write)
```

The first shows the agent's own progress notes, the second its saved work and the third the screenshots it sees. The fourth counts evidence reads. That count resets to 0 after each gated write, meaning a write to the results file that the hook allows only after evidence has been opened. Running all four in a `tmux` grid gives her a live view of every primitive.